**Give `--control-fd` a dedicated, read-only end**

`--control-fd`, which tells the Anthropic Sandbox Runtime (`srt`) which descriptor to read config updates from, should be given a dedicated, read-only end. srt puts a pipe or socket into non-blocking mode, and that flag lives on the open file description. Anything else holding the same description gets `EAGAIN` from its own blocking reads from then on. Two examples are a shell's `exec 3<fifo` and a `pass_fds` of a descriptor that the parent goes on using.